Someone styling material for a garden center, a botanical brand or a line of natural products, or preparing a food presentation or farm-to-table content, will find those five uses named together in one theme of the theme-factory skill. Anthropic's anthropics/skills repository on GitHub lists them as the best uses of the theme called Botanical Garden.